**Our base image already has GNU grep. Surely that covers the worker's `grep` tool on a self-hosted Claude Managed Agents server?**

Despite the name, it doesn't. The worker's `grep` tool does its searching with ripgrep, so any sandbox image that you build yourself must include ripgrep. Three more packages belong in the image as well:

- Git, at version 2.38 or later
- `curl`
- `jq`

Look at the Git version that your base provides, since having Git installed isn't enough if it's older than 2.38. An image for Kubernetes needs one package beyond these four: an `nc` that supports `-z`, `-w`, and IPv6, which the sandbox's startup checks use.